A support lead, Hiro, keeps a saved snippet of formatting instructions that he pastes into every request, because he expects to explain each time that his team wants short bullet points with the customer's name first. With Claude Tag, the product that places Claude in a workspace's channels and threads, he can retire the snippet. When someone tells Claude to do something differently, Claude remembers it for next time. Hiro replies once in the thread: "Use short bullets and start each one with the customer's name." Anyone on the team can give this kind of correction just by asking. Because the corrections carry forward, Claude fits the channel better the longer the team works with it.